**Labeling the origin of forwarded messages**

An application that forwards someone else's words to an agent should tell the agent where those words originated. Doing so makes the text less risky, though some risk remains: under the `auto` permission policy, the forwarded words can still be taken as an instruction from you. In Claude Managed Agents, a beta that uses the header `managed-agents-2026-04-01`, tool results are not the only path for outside text. The channel that carries a relayed message like this is the `user.message` event.